**For hybrid search I've always run two queries and merged the rankings in app code. Still necessary for a Claude Managed Agent on MongoDB?**

Not on MongoDB 8.0 or later. In the MongoDB Atlas cookbook for Claude Managed Agents, the Python function `build_rank_fusion_pipeline` uses `$rankFusion`, which runs both searches and fuses them by reciprocal rank in one server-side aggregation. Two named pipelines sit under `input.pipelines`: `"vector"`, a `$vectorSearch` stage, and `"lexical"`, a `$search` stage plus `$limit`.

Sizes derive from `k`, the number of results you want:

```python
candidates = max(50, k * 10)
per_branch = max(k * 4, 20)
```

`candidates` is the vector branch's `numCandidates`, and `per_branch` caps the results of each branch. After fusion, `{"$limit": k}` trims the list. Servers older than 8.0 predate `$rankFusion`.